Claude Haiku 5.5 and the Sonnet 5 models (Claude Sonnet 5, Claude Sonnet 5.5 and Claude Sonnet 5.6) share one rule for the sampling parameters `temperature`, `top_p` and `top_k`: a non-default value is rejected. That rule describes Claude API version `2023-06-01`, where acceptance varies by model. It is narrower than the behavior of Claude Opus 4.7 and later, which return a 400 even for the default value. Under API version `2026-10-21` the distinction disappears, because all three parameters are rejected on every model.